**Looking for a list of standard widths**

Amara, a front-end developer at a gym chain, is building a class schedule for Claude. She habitually starts with three fixed sizes for phone, tablet, and desktop, and she asks which pixel values Claude snaps to.

There are none. Her schedule is an MCP App, an interactive interface that appears within Claude's conversation, and MCP Apps always fill the container width with no fixed breakpoints. The layout has to be responsive from 320px up to fullscreen.

Two tools do the work. Container queries let the schedule respond to the space it has been given. The host, meaning the Claude interface that contains the app, passes layout hints through `hostContext`, and Amara should use the `hostContext` CSS variables together with those queries.